A hepatology researcher dissociated liver samples that looked quite red, and she suspects blood ended up in her single-cell RNA-seq preparation. She wants a number that shows how much.

The scverse QC guidelines in the single-cell-rna-qc skill, part of Anthropic's bio-research plugin, cover this with hemoglobin content: the percentage of a cell's counts from hemoglobin genes. It indicates blood contamination in non-blood tissues and is particularly important for tissue samples such as brain and liver. To select the genes, the guidelines give two patterns to match against gene names:

```
^Hb[^(p)]
^HB[^(P)]
```

The first fits mouse names (Hb*) and the second fits human names (HB*). Both are written to exclude one gene, Hbp1 in mouse and HBP1 in human. She picks the pattern for her species and computes the share of each cell's counts from the matching genes.